Marisol maintains an internal tool that adds and removes staff accounts in Zoom, and she wants a trustworthy list of the calls available for managing users and groups. She has seen blog posts with conflicting paths.

The Zoom Plugin, a Claude plugin for planning, building and debugging Zoom integrations, includes such a list. It lives in Anthropic's knowledge-work-plugins GitHub repository at `partner-built/zoom-plugin/skills/rest-api/references/scim2.md` and calls itself the authoritative endpoint inventory for the Zoom SCIM2 API, Zoom's set of `/scim2` endpoints for users and groups.

Its claim to authority rests on how it was made. The file mirrors the official Zoom API Hub OpenAPI document for SCIM2, and its methods and paths are generated from that document's `paths` object. Marisol can read endpoint methods and paths from it and set the blog posts aside.